A client that reads a streamed, schema-constrained response from Claude Fable 5.2 receives the content in smaller pieces than a model newer than version 5.5 would send. The same is true of Claude Haiku 5.5, Claude Mythos Preview and the other models numbered 5.5 or below. Piece size during streaming is one of the response differences for structured outputs on Claude 5.5 and earlier models.